An overnight job is about to crop the photo out of every page in a used-car dealer's scanned flyers. The developer's prompt says only "tell me where the car picture is," and nobody has looked at a single result on screen.

Two changes should come before the run. Claude's spatial reasoning has limits, and coordinate accuracy through the Claude API is best when the prompt states the expected format. A better instruction reads: "Return the bounding box of each car photo as `[x1, y1, x2, y2]` (top-left and bottom-right corners) in pixel coordinates." A bounding box is the rectangle that encloses the element.

The second change is a visual spot-check ahead of processing at scale. The developer draws the returned rectangles on a handful of flyers and confirms that they frame the cars. Only then does the full collection get queued.